**Q: I figured the trick with AI research was crafting one perfect prompt up front. My first tries keep falling short, so am I doing it wrong?**

A first attempt that falls short is part of the method. Claude Academy's AI Fluency for Small Businesses course teaches the Description-Discernment loop, in which you describe what you want and then judge the response, and it calls this loop iterative. Whatever you learn from each AI response should be used to refine your next prompt.

Say you ask about tax changes and the answer covers federal rules when you cared about your state. That response shows your prompt lacked a geographic scope, so the next prompt should name the state.